The account-level activity types of the Compliance API Activity Feed, which belong to a member's account and have a `null` `organization_id`, number eleven:

* Sign-in and sign-out: `magic_link_login_succeeded`, `social_login_succeeded`, `user_logged_out`
* Account deletion: `account_deleted`
* Trusted devices: `trusted_device_enrolled`, `trusted_device_credential_rotated`, `trusted_device_revoked`
* Step-up verification: `step_up_authentication_succeeded`, `step_up_authentication_failed`, `step_up_credential_enrolled`
* Personal settings: `claude_user_settings_updated`

SSO sign-ins (`sso_login_*`) are not among them. A `claude_user_settings_updated` activity that has an `organization_id` belongs to that organization and is not treated as account-level.